**After a local workaround in tau2-bench's `pyproject.toml`**

Changes made to tau2-bench's `pyproject.toml` to get `uv` to resolve should stay uncommitted, because they are workarounds for one local clone rather than fixes for the upstream project. That advice comes from `TAU_BENCH_SETUP.md` in Anthropic's "Picking the Right Model" workshop. The guide adds one more step between the edit and the next `uv sync`: remove the file that the edit has made stale, which is `uv.lock`.